`CMA_SKILLS__MAX_NAME_CHARS` is the environment variable for `skills.max_name_chars`, which fixes the longest `name` allowed in a `SKILL.md` file on a self-hosted Claude Managed Agents server. The default is `64`, and the setting can be raised to `255` at most. The `description` in the same file has its own length limit, `skills.max_description_chars` (`CMA_SKILLS__MAX_DESCRIPTION_CHARS`), with a default of `1024`.